**Q: What happens in Claude Desktop if I typo a value in an MCP server's `toolPolicy`, say `block` instead of `blocked`? Does the whole server disappear?**

It used to be dropped, but Claude Desktop v2.37337.1 (2026-10-13) changed that. `toolPolicy` is the field of a `managedMcpServers` entry that maps tool names to `allow`, `ask` or `blocked`. From that release, any other value, including your `block`, blocked that one tool. A `toolPolicy` that was not a map of tool names at all blocked every tool.

In both cases the entry was kept, with a configuration error, instead of being dropped. A server that is still present while some or all of its tools are unexpectedly blocked may have such a mistake, so check the configuration error and the policy's values.